The value `2026-10-21` appears as a header in the example curl request that retrieves an organization invite from the Claude API.

```bash
curl https://api.anthropic.com/v1/organizations/invites/$INVITE_ID \
    -H 'anthropic-version: 2026-10-21' \
    -H "Authorization: Bearer $ANTHROPIC_API_KEY"
```

That value is a string, and the header carrying it is optional on the Get Invite endpoint, `GET /v1/organizations/invites/{invite_id}`. The name of the header is `anthropic-version`.